Field technicians at an elevator-maintenance company troubleshoot faults with a chat tool over many back-and-forth turns. The tool calls the Messages API on Amazon Bedrock, and its developer must pick a model whose diagnostic reasoning carries from one turn to the next.

The relevant feature is preserved thinking, which determines whether Claude can use a thinking block returned from an earlier turn. Amazon Bedrock offers it in the Messages API on four models: Claude Fable 5.1, Claude Opus 5.5, Claude Sonnet 5.5, and Claude Haiku 5.5.

Amazon Bedrock (bedrock-runtime) is a separate platform with a nine-model list, so the developer should confirm which one the tool calls before planning around a model such as Claude Opus 5.6.

After choosing, he sends assistant turns back unchanged. These models reject `thinking: {"type": "enabled"}` with a 400 error, so he sends `"adaptive"` or leaves `thinking` out.